**Q: Our team keeps a plugin marketplace on GitHub. Can I do a dry run to see if it will sync into claude.ai before I hook it up?**

Yes. The Plugins API, which only Claude Enterprise organizations without HIPAA readiness enabled can use, has an endpoint for this called Validate Plugin Marketplace Repository. Send a `POST` to `/v1/organizations/plugin_marketplaces/validate_repository` with the address of your public GitHub repository, and it tells you whether the marketplace would synchronize into claude.ai. The check neither connects the marketplace nor stores it.

If your marketplace is packaged as a `.zip` of the marketplace directory instead of sitting in a public repository, use the sibling endpoint, Validate Plugin Marketplace Archive.